"Please hook up the lab scheduler" is the whole message that a developer at a ceramics research institute sent to the administrator. Three rounds of follow-up questions came back.

In Claude Enterprise, an Owner (Owner or Primary Owner) adds a server behind an MCP tunnel as a custom connector, using details that the engineer supplies. One message can carry all of them:

1. **The connector URL**, made of the route name, the tunnel domain and the server's path, in the form `https://docs.abc123.tunnel.anthropic.com/mcp`.
2. **The authentication settings** that the Owner should choose in the dialog.
3. **The OAuth client ID**, if there is one.

The Owner then works in **Organization settings > Connectors** in claude.ai. If the OAuth authorization server is inside your network or its source-IP allowlist blocks Anthropic, determine which OAuth procedure applies first, since it may replace the standard steps.